Tobias, a backend developer, uses his company's review add-on every morning in the Claude tab of Claude Desktop on 3P. When he opens a Code session to work on a repository, the add-on's slash command isn't there, and he has started pasting its instructions in by hand.

The cause is how the plugin was delivered. His administrator copied it into the organization plugins directory (`org-plugins/`), the system-wide folder that Claude Desktop loads plugins from. Plugins in that directory are available in the Claude tab, but Code sessions don't load their skills, commands, sub-agents, or hooks.

The fix belongs to the administrator: a plugin that must reach Code sessions should be distributed through a plugin marketplace instead of `org-plugins/`. Until that happens, Tobias can use the plugin in the Claude tab only.